**Q: Is programmatic tool calling limited to Anthropic's own API, or can I get it through a cloud provider?**

Four platforms offer programmatic tool calling, the feature that lets Claude invoke your tools from code running in the code execution container:

- Claude API
- Claude Platform on AWS
- Claude Models on Google Cloud (Anthropic managed)
- Microsoft Foundry (hosted on Anthropic)

Each one exposes it through the Messages API, with stable status. The supported models differ by platform, and the differences all concern the Claude Mythos family. Claude Platform on AWS lists no Mythos model, and Claude Mythos Preview is listed for the Claude API alone. The Fable, Opus, Sonnet and Haiku entries match across all four.